To save time, a developer at a sports league has the roster MCP server accept every request that comes in over the link from Claude. His reasoning is that anything arriving that way must have been sent by Anthropic.

An MCP tunnel in Claude Enterprise doesn't support that assumption. Its TLS session encrypts traffic from Anthropic to the league's proxy, but it offers no proof that a given request originated at Anthropic. A system sitting between Anthropic and the proxy can send its own requests to the proxy, even though Anthropic restricts tunnel access. Such a system can also drop traffic, which the TLS session doesn't prevent either.

Because injected requests are possible, each MCP server must authenticate its callers. The developer should replace the accept-all behavior by requiring OAuth on the roster server, the layer that blocks unauthorized tool use by traffic that has reached it.